Two teammates at a game studio share the same MCP server, which supplies tools to Claude Code. Lena's sessions work, while Oskar's requests fail:

```text
API Error: 400 ... tools.N.custom.name: String should have at most 128 characters
```

Oskar's older version explains the difference. The server lists a tool whose full name, in a form such as `mcp__<server>__<tool>`, is longer than the 128 characters the Claude API accepts. Before v2.1.292, Claude Code sent such a tool anyway, and the API rejected every request that included it. From v2.1.292, Claude Code leaves the tool out and the server's other tools keep working, which is what Lena sees.

Running `claude update` gives Oskar the newer behavior, although the long-named tool is then omitted. To use it, they shorten the tool's name if they maintain the server, or give the server a shorter name in their MCP configuration.